An engineer building a server-repair agent reads Anthropic's Terminal-Bench 3 cost figures. Her own test rig executes commands inside one container per scenario, and she wants to know whether those numbers came from a similar arrangement.

They came from Claude Managed Agents with two custom tools replacing the platform's built-in tools: a shell and a file editor. The evaluation harness ran both tools in each task's own container. Everything else stayed at the platform's default settings for external accounts. Terminal-Bench is a public terminal-agent benchmark, and its 74 tasks in version 3.0 were run twice per model at `high` effort, on August 27 to 28, 2026.

The arrangement matches her rig: Claude Managed Agents hosts the agent while a shell and editor run in containers that the harness provides. The agents in those runs had no general internet access.